**Briefing: What Anthropic's 2026 Prompting Article Says About Particular Models**

**Document.** "Best practices for prompt engineering for 2026" appeared on claude.com on November 10, 2025. In it, Anthropic assembled practices from the team behind Claude, ordered from simple core habits to advanced methods for complex projects. Three of its statements are tied to a model generation or to newer models as a group.

**Claude 4.x.** The article noted that Claude 4.x and similar advanced models pay very close attention to the details of examples placed in a prompt. Its advice followed from that: make sure each example aligns with the behaviors you want to encourage, and minimize any patterns you want to avoid.

**Claude 5 generation models.** Anthropic calls prompt engineering the essential building block of context engineering, which it describes as an increasingly important part of working with large language models. For Claude 5 generation models, it says prompting is converging with context engineering, meaning "less scaffolding, more curation."

**Newer models, with no version given.** Explaining why an instruction matters produces more targeted responses, according to the article, and this is particularly effective with newer models that can reason about underlying objectives. The illustration concerns formatting. "NEVER use bullet points" is labeled less effective than a statement that the user prefers natural paragraphs because flowing prose is easier to read and more conversational. Anthropic's explanation is that a model which understands the reasoning behind the rule can make better decisions about related formatting choices.